**I'm new to the organization side of the Claude API and want to add an external key config. Which call do I make, and who ends up owning the config?**

Use the Create External Key operation, which is a POST to the base path of the Claude API's External Keys endpoints:

```
POST /v1/organizations/external_keys
```

The external key config that this call creates is owned by the caller's organization. The path ends at `external_keys` with no ID after it. That detail matters because a POST to `/v1/organizations/external_keys/{external_key_id}`, with an ID appended, is a different operation: Update External Key, which partially updates a config that already exists.